**Is letting Claude fix its own SQL worth the extra code?**

*I've built a few natural-language-to-SQL prototypes and assumed a strong prompt is all you need. Does a retry step really add anything?*

It does. The Claude Cookbook guide "Text to SQL with Claude" (September 23, 2024) says its self-improvement loop makes a Text to SQL system far more reliable for real-world applications. The loop executes the SQL that Claude generated, and when execution fails it sends the error message and the failed query back so that Claude can correct them. In the guide's Python code, this function captures the feedback, with `run_sql` being the helper that executes a query:

```python
def execute_sql_with_feedback(sql):
    try:
        result = run_sql(sql)
        return True, result, "Query executed successfully."
    except Exception as e:
        return False, None, str(e)
```

The loop defaults to `max_attempts=3`, a value you can adjust for your use case. It reacts to execution errors only, so a query that runs but answers wrongly ends the loop as a success.